**Four design paths compared: step 7 of `rfq-to-quote` in Claude for Manufacturing**

The `rfq-to-quote` skill in the Claude for Manufacturing plugin obtains a Fusion model for estimating at step 7, its design step. The route depends on what the job starts from.

| Path | Starts from | Method | Status |
|---|---|---|---|
| A | Text specs | Create-from-scratch calls in a new document | Has not been run |
| B | A prior part's model | Open, apply and save as new (`adapt-prior-model.md`) | Not run through the connector in the repository |
| C1 | A customer's STEP file | Import as bodies into a new document | Unverified, never run through the connector |
| C2 | A drawing | Create-from-scratch calls in a new document | Prismatic features verified |

Paths A and C2 share the same calls and differ in where the dimensions come from. Both build in a document that the step creates itself, named `<inquiry>_L<line>_<part>_R<rev>`, and the name is reported. They do this even when the open document is empty, since it belongs to the user and a replayed script has been seen to land geometry in an "empty" one. A customer's file, or any document with other content, is never built in.

Verification on C2 covers prismatic features only. For threads, lofts, sheet metal and anything else, the plugin's CAD adapter tells Claude to build the feature if it works and to say it was not verified.

Path C1 generates nothing: it makes no sketch, no extrude and no change to the imported bodies. It reads the bounding box, the volume and the planar and cylindrical faces, and it needs the STEP file on the machine running Fusion.